Priya runs an agent that drafts database migration plans for a logistics company. Putting every turn on the most capable model is safe but expensive. A mid-tier model is cheap until it reaches the one decision that needed more judgment, and by then it has committed. She has started sketching a workaround: detect the hard case, package the context, call a bigger model, and splice the answer back in.

Claude Managed Agents, used under the `managed-agents-2026-04-01` beta header, does this inside the session with an advisor. An advisor is a second, more capable model that the working model can consult in the middle of a turn. Priya keeps her mid-tier model for the routine work and names the stronger one in the agent's `multiagent` roster, for example `{"type": "advisor", "model": "claude-opus-5-5"}` for an agent on `claude-sonnet-5-5`. Her escalation code becomes unnecessary. Advisor tokens bill in addition to the working model's tokens.